# How to open a Claude Code deep link from the shell

A deep link is a `claude-cli://` URL that starts Claude Code in a new terminal window. Clicking is optional: a shell script, an alias or an automation can open the same URL by handing it as an argument to the operating system's URL-opening command. Every command below relies on the `claude-cli://` handler that Claude Code registers on the machine, so that registration must have happened first.

Each example opens the local clone of `acme/payments` with the prompt "review open PRs".

**macOS** has the built-in `open` command:

```bash
open "claude-cli://open?repo=acme/payments&q=review%20open%20PRs"
```

**Linux** uses `xdg-open`, which most desktop environments provide:

```bash
xdg-open "claude-cli://open?repo=acme/payments&q=review%20open%20PRs"
```

Minimal server images, containers and WSL distributions often omit the `xdg-utils` package that contains this command. If the shell cannot find it, install the package, for example with `sudo apt install xdg-utils`.

**Windows PowerShell** uses `Start-Process`:

```powershell
Start-Process "claude-cli://open?repo=acme/payments&q=review%20open%20PRs"
```

**Windows `cmd.exe`** uses `start` with one extra argument. The first quoted argument to `start` is read as a window title, so an empty pair of quotes goes ahead of the URL:

```cmd
start "" "claude-cli://open?repo=acme/payments&q=review%20open%20PRs"
```

Success looks the same on all three operating systems. A new terminal window opens, Claude Code is running in it, and the prompt is already typed in. Claude Code holds the prompt until you press Enter.